When no Claude Code session will start on a cloud provider or a custom base URL, check whether the computer's managed settings are missing both `forceLoginOrgUUID` and `allowedAdminConsoleOrgUUIDs`. Leaving out both keys produces that result when `enforceAnthropicSignIn` is set. Administrators using the Enterprise Admin Console should also know that this key does nothing if Claude Code can't read the managed settings in which it appears.